# What Claude Desktop v1.40609.0 brought to managed configuration

Administrators configure Claude Desktop through managed keys. A key has an MDM name for plist or registry deployment and a JSON shape for a local file or for bootstrap remote configuration, which the app fetches from a bootstrap URL. Release v1.40609.0 (2026-08-27) added two keys. `sshHostAllowlist`, a `string[]` holding the SSH host allowlist, shipped as Beta. `disableConfigDeprecationWarnings`, a `boolean`, hides configuration deprecation warnings. The follow-up release, v1.40609.1 (2026-08-30), changed no configuration.

The JSON shape published for v1.40609.0 was:

```json
{
  "codeSurface": {
    "sshHostAllowlist": ["<string>"]
  },
  "bootstrap": {
    "relaunchEnforcementHours": "<integer>"
  },
  "appearance": {
    "disableConfigDeprecationWarnings": "<boolean>"
  }
}
```

The middle entry carried a restriction. In that release, `relaunchEnforcementHours` was honored only in served configuration, meaning a bootstrap URL. A value placed in a local configuration file or in device management was ignored with a warning. This arrangement did not last: v1.46388.1 (2026-09-04) moved the nested path to `lifecycle.relaunchEnforcementHours` and allowed device management to set the key too.

One existing key changed status in v1.40609.0, as `allowedPluginMarketplaces` lost its Beta marking.

The warning-hiding key arrived together with a list of deprecated keys, values and formats. Each deprecated form was accepted until October 7, 2026, 12:00 PM Pacific Time. Users were shown two notices before then. An in-app warning began on September 10, 2026, and `disableConfigDeprecationWarnings` could hide it. A final reminder covered the 24 hours before the cut-off, and the key had no effect on that one.